`exec "$@"` is the required final call of a Claude Code corporate launcher, the script set in `CLAUDE_CODE_PROCESS_WRAPPER` (v2.1.208 or later, ignored on Windows). It makes the script replace itself with Claude Code:

```bash
#!/bin/sh
# Your organization's setup: enter the sandbox, apply
# network controls, or inject credentials.
exec "$@"
```

A launcher that forks a child and exits leaves an orphaned Claude Code process that the background service can't track. Agent view marks that session failed with a message naming the launcher, and the service reaps what the launcher left behind.